A bakery owner types one question into an AI tool about wholesale trends, gets a bland reply, and closes the tab. His mistake is treating the exchange as a single shot. Claude Academy's AI Fluency for Small Businesses course teaches a different pattern, the Description-Discernment loop, and says that fluent AI use happens inside this tight cycle. It has four moves. He describes what he wants. The model responds. He discerns what in the response is useful. Then he describes again, more sharply this time. Applied to the bakery, he would ask about wholesale trends, read the reply to separate the helpful parts from the vague ones, and send a second, tighter request built on what he noticed.